The config file for a meeting-agenda generator has one blank value left, the profile ID that each Claude request must carry. Its developer has searched her terminal history and her email, and neither has it.

The value is in the Claude Console. During setup on Claude Platform, the Console asked about her end users, and she answered **No** with Enterprise Frontier Safeguards (EFS) selected. Her application had no approved user profile, so that answer created or selected one to cover the whole application, a path that also requires holding the key and bucket. Its ID is copied from the Console's **User profiles** page.

The copied ID goes in the `anthropic-user-profile-id` header of every request, through the workspace with EFS on. Having the ID doesn't finish the job, because the profile still awaits Anthropic's approval, and test requests come after that approval.